**I tried putting `tools` in my `POST /v1/sessions` body and then wondered whether it belongs under some `config` object on the agent. Which is it for Claude Managed Agents?**

Neither. In Claude Managed Agents (beta header `managed-agents-2026-04-01`), tools are configured when you create the agent. The `tools` array is a top-level field in the JSON body of `POST https://api.anthropic.com/v1/agents`, next to `name` and `model`:

```json
{
  "name": "Coding Assistant",
  "model": "claude-opus-5-6",
  "tools": [
    {
      "type": "agent_toolset_20260401",
      "default_config": { "permission_policy": { "type": "auto" } },
      "configs": [
        { "name": "web_fetch", "enabled": false },
        { "name": "web_search", "enabled": false }
      ]
    }
  ]
}
```

Create the agent first. The session then points at it, for example with `"agent": "agent_abc123"`. If one session needs different tools, it can override them for that session only through the `agent_with_overrides` form of `agent`.